**`claude_tag_category` in Get Cost By Dimension**

`claude_tag_category` splits Claude Tag (Claude in Slack) spend in the Claude API's beta endpoint `GET /v1/organizations/analytics/cost`:

- `engaged`: a person addressed Claude in a channel or thread
- `proactive`: Claude responded without being addressed
- `scheduled`: a scheduled routine ran
- `monitoring`: Claude watching a channel it was asked to monitor
- `dm`: direct messages with Claude

It is populated only when listed in `group_by[]` and is null for usage that is not Claude Tag. New categories may be added over time.